Which other agents may receive delegated work is part of an agent's own configuration in Claude Managed Agents, set when the agent is created. The same setting covers dynamic workflows: they stay on unless disabled, and for runs a line must be added to the system prompt. The shape is:

```
{
  type: "multiagent_20261001",
  subagents: {type: "enabled", predefined_agents: [...]},
  workflows: {type: "enabled"}
}
```

This object is the value of `multiagent`, an optional field of `agents.create()`.